**Why an agent that never idles can still lose its Claude prompt cache**

It seems natural that back-to-back requests would always hit the prompt cache, the stored prefix that the Claude API lets later requests read at reduced price. The clock rule says otherwise. An entry's TTL, its lifetime, is counted from the moment the writing or reading request *starts*, and it keeps running while the response is being generated.

Take three agents on Claude Opus 5.6, each using the default 5-minute TTL.

- **Agent A** generates for about 40 seconds and sends its next request at once. Starts are under 5 minutes apart, every read renews the timer at no added cost, and the entry stays warm for as long as the loop continues.
- **Agent B** generates for 4 minutes and then runs tools. About 1 minute is left, so a 30-second tool step hits the cache and a 2-minute step finds the entry expired.
- **Agent C** generates for 8 minutes and follows up immediately. It has no idle time, yet the entry lapsed during the generation.

The quantity that separates them is the start-to-start gap between requests sharing the prefix, generation included, and that gap is the basis for choosing a TTL. Agent C, and Agent B on its slower turns, fall in the range of 5 to 60 minutes, where the 1-hour TTL earns back its 2× write price:

```json
"cache_control": {"type": "ephemeral", "ttl": "1h"}
```

Reads renew a 1-hour entry free of extra charge too. On Claude Fable 5.2, Claude Fable 5.1 and the Mythos counterparts, the cheaper remedy in this range is usually a keep-alive: the previous request re-sent with `max_tokens: 0` on the 5-minute TTL before the entry expires.